**Will the API reject an empty compaction block for me?**

Q: I pass whatever `compaction` block I receive into the next thread's create request. Surely validation catches one where `content` is `null`?

A: Only under one header. Normally the Claude API ignores a `compaction` block whose `content` is `null` and raises no error, which leaves the new message thread holding none of the earlier conversation. If the request carries the `compact-2026-09-04` beta header, it returns a 400 error instead of succeeding quietly.

Either way, such a block is no basis for a thread. When you use threshold compaction (the beta `compact_20260112` edit), read `content` yourself before building the create request. A `null` value means no summary exists, so resend the request, write your own summary (not while an async tool call is running), or send the full conversation without `thread`.